**Q: We have a Python backend and a TypeScript service, both calling the Claude API. Do I need to learn two sets of exception names?**

For the per-status classes, one list covers both. The Python SDK exposes them under `anthropic.*` and the TypeScript SDK under `Anthropic.*`:

| Failure | Class |
|---|---|
| 400 | `BadRequestError` |
| 401 | `AuthenticationError` |
| 403 | `PermissionDeniedError` |
| 404 | `NotFoundError` |
| 422 | `UnprocessableEntityError` |
| 429 | `RateLimitError` |
| >=500 | `InternalServerError` |
| Network failure | `APIConnectionError` |

A 404 from the Claude API is therefore `anthropic.NotFoundError` in your Python backend and `Anthropic.NotFoundError` in your TypeScript service. Statuses of 500 and above map to `InternalServerError`, while a network failure is reported as `APIConnectionError`.